Teams that define agents with Terraform write tool settings a little differently from the JSON form. Where JSON has `{ "name": "web_fetch", "enabled": false }`, HCL uses the tool name as a key, and the toolset name serves as a key too. For Claude Managed Agents (beta), the block goes in the `tools` argument of an `anthropic_beta_agent` resource.

```hcl
tools = [
  {
    agent_toolset_20260401 = {
      configs = [
        { web_fetch = { enabled = false } },
        { web_search = { enabled = false } },
      ]
    }
  },
]
```